**Q: I'm writing up the Quality Supervisor plugin for our QA wiki. I count eight separate analyses in it. Is that right, and what are the exact names?**

Eight is correct. The Claude marketplace listing for Quality Supervisor, a plugin that works with Qase, names these analysis components:

1. `analyzing-change-impact`
2. `analyzing-test-coverage`
3. `analyzing-test-flakiness`
4. `assessing-release-readiness`
5. `linking-test-cases`
6. `prioritizing-automation-candidates`
7. `reporting-quality-pulse`
8. `triaging-test-failures`

Besides those eight, the plugin includes a Qase connector to `mcp.qase.io`, the `/quality-report` command, `quality-supervisor`, which routes quality questions to the right analysis, and a PreToolUse component that runs before a tool call.